# Glossary: terms used when linking a cloud account to an Anthropic organization

**Linked cloud account.** An AWS account, Google Cloud project, or Azure subscription that an organization has proved it administers, so that the Anthropic programs it is approved for can apply where it uses Claude. Those three clouds (AWS, Google Cloud, and Microsoft Azure) are the ones available.

**Verification Portal.** The place where organizations request Anthropic's programs and enter the ID of the account to link.

**Identify, grant, verify.** The three stages of linking, in order. You name the account, you grant verification access, and then you verify it. An admin of the account runs a short setup in the cloud, and the portal checks the result. A finished account shows as Linked.

**Verification access.** Read access that Anthropic receives during the second stage. What it includes varies from one cloud to another, and you can take it away later.

**Covered platform.** A Claude platform in the linked account that the link extends to.

| Claude platform | Covered by linking |
| --- | --- |
| Amazon Bedrock | AWS account |
| Claude Platform on AWS | AWS account |
| Claude Models on Google Cloud (Anthropic managed) | Google Cloud project |
| Claude Models on Google Cloud (Google managed) | Google Cloud project |
| Claude in Microsoft Foundry | Azure subscription |

Read by cloud, the count is two platforms for AWS, two for Google Cloud, and one for Azure. Coverage doesn't replace approval for a program.

**Account limit.** The default cap of 10 linked accounts on each cloud, shared by organizations that are linked together in the portal. Past it, the portal says "Account limit reached". An account can be linked to one organization at a time.